**A 2,048-character cut on older Claude Code versions**

Server instructions or upfront tool descriptions from a Model Context Protocol (MCP) server that end at 2,048 characters match the shorter limit that Claude Code used in versions earlier than v2.1.296. If a description loaded on demand through tool search is also cut that short, it fits the behavior of versions earlier than v2.1.295, which applied the shorter limit to all tool descriptions. The current defaults are 4,096 and 16,384 characters.